# Questions administrators ask about Claude Code mods

**Are mods isolated from the machine?**
No. A mod is a plugin whose code runs inside Claude Code, unsandboxed, with the installing user's permissions. Claude Code v2.1.286 and later has mods on unless an administrator restricts them.

**We set `CLAUDE_CODE_ENABLE_FUNCTION_HOOKS` to `0` during early access. Are mods still off?**
Not on v2.1.287 or later, where the variable is ignored at every value and mods stay on. Swap it for `allowManagedModsOnly`, an option of the built-in guard (the policy mod that loads ahead of users' mods), set in managed settings.

**We deny `Read(.env)`. Can a mod still read the file?**
Yes. It can call `$.fs.read` on the file, or start a program that does the reading. A mod's `$.fs` and `$.process` calls can go around permission rules and `PreToolUse` hooks.

**Will users at least see a prompt when a mod calls a tool?**
Don't count on it. When the mod itself makes the call, for example with `$.tool.call` or `$.mcp.call`, the call can skip permission prompts, permission rules, an `ask` from a hook, and the auto mode classifier.

**Can a mod interfere with our managed MCP servers?**
From v2.1.323, a user's mod can stop one from connecting. Running `/mcp` in that user's session shows the server as held by the mod. Refusing user-installed mods with `allowManagedModsOnly` prevents this.

**How do we limit a mod's own calls?**
There are two ways, and they apply to file, process, and tool calls alike. Keep the user's mod from loading, or handle its calls in a policy mod that your organization installs.